**Who can invoke a Claude Code skill by default**

Out of the box, any skill in Claude Code can be started from two sides. A user invokes it by typing a slash and its name, as in `/skill-name`, while Claude may load it automatically when it fits the conversation. A skill author who wants to narrow this adds a field to the frontmatter of `SKILL.md`. To stop Claude from invoking the skill on its own, the field is `disable-model-invocation: true`. To make Claude the only invoker, it is `user-invocable: false`.